Claude for Government lets each agency connect its own identity provider for single sign-on, and setup is self-serve in the admin portal. The Anthropic platform also supports group mappings through SCIM, a standard for provisioning users and groups from an identity provider. These mappings set rate limits, dollar caps and allowed models for each seat tier.